Everything in the admin script of a concert-lighting rental company runs on one login token: members, workspaces, machine identities. The last step, added out of curiosity to read the organization's stream of activity, is the only call that fails.

The two Admin API credentials differ in reach. For a Claude Console organization, an OAuth token with the `org:admin` scope covers nearly all Admin API endpoints, including the OAuth-only ones for service accounts, federation issuers and federation rules. An API key covers most endpoints, though not those. The Compliance API's Activity Feed is an exception in the opposite direction: it does not take the token and needs an Admin API key (`sk-ant-admin...`).

So the Activity Feed step runs separately with the key in `ANTHROPIC_API_KEY`. The other steps keep `ANTHROPIC_AUTH_TOKEN` in a shell where that key variable is unset, since the SDK and the `ant` CLI prefer the key when both exist.